**Claude Platform on AWS through the console: what are the restrictions?**

*Considering Claude Platform on AWS as our connection in the Enterprise Admin Console. Will terminal Claude Code and the Microsoft 365 add-in ride along on it?*

They won't. Claude Code running outside Claude Desktop doesn't use the Claude Platform on AWS connection, and the Claude for Microsoft 365 add-in is unable to connect through it. Identical limits apply to Claude Models on Google Cloud (Anthropic managed).

Both connections carry a version requirement too: Claude Desktop 19.9903.0 or later. Check device versions before choosing either for your Claude Desktop 3P deployment, and don't count on these two connections for terminal Claude Code or the add-in.